When no turn succeeds on a self-hosted Claude Managed Agents server, and that server reaches its model through a model gateway, begin troubleshooting with the connection details. Two items come first: the address of the model gateway and the credential used with it. This symptom differs from the case in which only long replies fail, where the fixes involve buffering and read timeouts instead.